**I assumed `claude://` links only work when Claude Desktop is already open. Do I need to tell users to start the app first?**

No, that step is unnecessary. If Claude Desktop isn't running when someone opens a `claude://` URL, macOS, Windows, and Linux launch the app first. The operating system hands the URL over to Claude Desktop, which then reads two parts of it, the path and the query parameters, and navigates to the matching place inside the app. Take this link:

```
claude://claude.ai/new?q=Hello
```

Here the path asks for a new chat, and the query parameter `q` carries the text "Hello" for the prompt field. The handoff works this way whether the app was open or closed.